**`not_found_error` (404) in the Claude API**

`not_found_error` is the Claude API's type for HTTP 404, meaning the requested resource was not found. Examine the request URL, both its endpoint path and any resource IDs in it. The response body looks like this:

```json
{
  "type": "error",
  "error": {
    "type": "not_found_error",
    "message": "The requested resource could not be found."
  },
  "request_id": "req_011CSHoEeqs5C35K2UUqR7Fy"
}
```